**From response block to request field: copying a tool list**

Pinning by hand is a copy from a response into a request. Under the MCP connector's `mcp-client-2026-11-21` or `mcp-client-2026-09-15` beta header, the Claude API reports a Model Context Protocol server's tools in an `mcp_tool_listing` block. An entry for a tool on `example-mcp` is called plain `echo`, as the server lists it, and the server's name stays out:

```json
{
  "name": "echo",
  "description": "Returns the text it receives.",
  "input_schema": {
    "type": "object",
    "properties": { "text": { "type": "string" } },
    "required": ["text"]
  }
}
```

Such entries go into the `tools` field of the `mcp_toolset` whose `mcp_server_name` is `example-mcp`.